**`duration`, `repeat` and `scroll_amount` have no SDK limit**

`duration`, `repeat` and `scroll_amount` are computer tool inputs that the beta computer toolset in the Claude Python and TypeScript SDKs leaves unbounded. Your driver, the code that operates the desktop, sets the bounds. When a value is one the desktop shouldn't honor, for instance a huge `repeat` or `scroll_amount`, a `wait` lasting several minutes, or a point beyond the screenshot, raise `ToolError` and do not adjust the value to fit. The limit of 50 below is only an example choice.

```python
from anthropic.tools import ToolError

def check_repeat(repeat: int) -> None:
    if repeat > 50:
        raise ToolError(f"repeat={repeat} is too large; the limit is 50")
```